**When the Claude Code built-in guard loads**

The built-in guard, `sec-default@builtin`, is the policy mod Claude Code runs ahead of user-installed mods. It loads if either condition holds: the machine has managed settings or a `managed-mcp.json` file, or the session runs on `/login` credentials for a Team or Enterprise plan. Users with an API key, or on Amazon Bedrock, Google Cloud's Agent Platform, or Microsoft Foundry, get it only through the first condition. A session on a long-lived `CLAUDE_CODE_OAUTH_TOKEN` doesn't count as that login, even when the machine stores a Team or Enterprise login.